Marcus, a computer science student, makes up his AI rules as he goes. Some nights he lets a tool write whole functions, and other nights he refuses to touch it out of guilt. The inconsistency leaves him unsure what he is learning.

Claude Academy's AI Fluency for Students course encourages learners to replace that guesswork with a personal AI collaboration policy, a set of self-written guidelines for working with AI. Lesson 5 says the policy should include:

- when you will engage with AI, and when you won't
- how you will use it for learning
- your transparency commitments
- strategies for keeping your skills sharp

Marcus could use these four items as headings. Under the last one he might commit to solving some practice problems unaided, and under transparency he might note how he will disclose AI help on assignments.